**When a resumed request makes new context edits**

New edits to the context appear in a resuming request only after a server tool result. Until such a result exists, the request applies the same edits that were made before the pause. The behavior holds for Claude API requests that send back a token of type `available`, the token that marks a paused turn. It describes how context editing combines with Resumable Messages, which is in beta under the `resumption-2026-10-08` header.